A sales operations manager must justify to finance the money spent on a Claude skill that prepares reps for customer calls. A skill is a repeatable workflow, so its cost can be weighed against what the workflow is worth.

In Claude Enterprise, he starts from the Skills view in Analytics and exports the skills table to CSV. Next he gives each skill a rough value per run, such as the employee time it replaces; he estimates call prep at about $20. Then he computes net value in his spreadsheet:

```
net value = (value per run − cost per use) × total uses
```

With a cost of $0.90 per run against $20 of value, each use returns about 20x. The calculation currently happens outside the product, so the spreadsheet is where the ROI figure lives.